**What `"error"` mode does and does not flag**

Setting `prefix_mismatch_behavior` to `"error"` on the Claude API makes edits loud: it concerns the prefix check, which detects changes to the conversation before a replayed `thinking` block. It does not make a model switch loud. As of 2026-09-03, blocks that the current model cannot read are dropped by the separate model check, and the request returns 200 even in `"error"` mode. A successful response under this setting is therefore no evidence that the current model received all earlier reasoning.